Claude Quickstarts, the collection of starter projects in the GitHub repository anthropics/claude-quickstarts, has a prerequisite stated in the Getting Started part of its README: a Claude API key. The projects are built for making applications with the Claude API, and using them requires that key. A developer who does not yet have one can sign up for free at console.anthropic.com.